The head of litigation at a retailer is tired of restating how her company weighs lawsuits each time a new one arrives. She would like to say it one time. The In-house path of the `/cold-start-interview` skill, part of the litigation-legal plugin in the GitHub repository anthropics/claude-for-legal, is built for that. It captures the frame that matters are triaged against, meaning her risk calibration, her dispute landscape and how she writes. It does so once, so that every matter intake reads from it.

The path runs when role == `in-house`, the role for someone managing a portfolio of matters inside a company. The skill tells Claude to skip it entirely when the role is `firm-associate` or `solo`. Claude offers defaults where reasonable ones exist, and she can accept each one, edit it, or leave it blank to come back to.